**Q: Claude Code keeps asking about our project's conventions. I assume the only fix is writing some instructions file by hand from scratch?**

You don't need to start from a blank page. Run this command in Claude Code:

```
/init
```

It generates a `CLAUDE.md` file from the repository, so the assistant stops re-asking about your project's conventions.

The Claude Code champion kit in the Claude Help Center also lists this among the techniques worth sharing with colleagues, because anyone can reuse it. A one-line post is enough: running `/init` creates `CLAUDE.md` from the repo and ends the repeated questions about conventions. For `CLAUDE.md` examples that you want to keep around, a short page on the team wiki is a suitable home.